**Repeating a removal that already happened**

Suppose a cleanup script disables a workload identity federation rule for a workspace and is later run again with the same IDs. The rule's enablement for that workspace is gone by then, yet the second DELETE succeeds too, so the script has no need to check the current state first. This property is called idempotency, and the Claude API's beta Remove Federation Rule Workspace endpoint has it.